A sales manager at a furniture wholesaler wants quotes prepared automatically but not sent, so that each rep can look one over first. The developer on her team already has code that sends mail from Zoom mailboxes and asks how much must change.

Very little, going by the Zoom Mail reference in the partner-built Zoom plugin for Claude, found in Anthropic's knowledge-work-plugins repository. Creating a draft with the Zoom Mail REST API takes the same body as sending: a JSON object whose `raw` field holds the base64-encoded RFC 2822 message. The difference is the URL, which ends in `/drafts`:

```javascript
const message = `From: ${mailbox}\nTo: ${to}\nSubject: ${subject}\n\n${body}`;
const encodedMessage = btoa(message);

await fetch(`https://api.zoom.us/v2/emails/mailboxes/${mailbox}/drafts`, {
  method: 'POST',
  headers: {
    'Authorization': `Bearer ${accessToken}`,
    'Content-Type': 'application/json'
  },
  body: JSON.stringify({ raw: encodedMessage })
});
```